**One lever, one new cost-per-task figure**

Changing a single cost lever and then reading the new cost per task shows what that step did to an agent's spend. Anthropic publishes a hands-on version of this exercise, in which a working agent goes through the Claude Platform's cost levers singly and a fresh per-task figure follows every change. Since the material is a notebook that can be run, developers can execute the steps themselves. Look for it in the Claude cookbook under the title "Cost optimization on the Claude API."